**`name` in `server.json` and `mcpName` in `package.json`**

`name` in `server.json` is the name under which a Model Context Protocol (MCP) server is published to the MCP Registry (in preview). For an npm-packaged server, it must match the `mcpName` property in `package.json`.

In `server.json`:

```json
"name": "io.github.my-username/weather"
```

In `package.json`:

```json
"mcpName": "io.github.my-username/weather"
```

With GitHub-based authentication, the value has to start with `io.github.my-username/`, using your own username.